Step 4, "Compile," of the Claude Code Migration Kit is run by `prompts/05-survey-build.md`. It centers on the survey build, a single scripted build that runs the compiler across everything and emits the error list as a machine queue, sliced by module and ordered leaves-to-root. Parallel fixer agents work through that queue without compiler access. The daemon that owns the build is the only process that runs it, and the cycle repeats until the build is clean.